Imagine that an integration asks the Compliance API for an organization's Security posture results (the evaluation of its security controls), gets a 503 with `posture_evaluation_failed`, waits for `retry-after`, and succeeds on its second attempt. Both attempts leave an audit trace. The rule covers success and failure alike, provided that the request came from a parent-organization key or a single-organization key on Claude Enterprise, passed the key, scope, and version checks, and carried no query parameter. Each of the two requests to `/v1/compliance/organizations/{organization_id}/security_posture` appears as its own `compliance_api_accessed` activity.